Yesterday's Claude Managed Agents session is still working, yet a new one cannot reference the same agent. That split is what archiving produces: existing sessions continue, while new sessions are barred from referencing an agent, environment or memory store in that state. A continuing session is still affected in one way, because its writes never arrive in an archived memory store. The operation responsible is `.archive()`, and it is permanent.